**Could the Claude Code version explain why my `export` lines in `~/.bashrc` never reach the commands Claude runs in Claude Desktop? I'm on Linux and have already restarted the app.**

It could. Claude Code versions before v2.1.304 don't hand exported variables to the commands they run. When a variable exported in `~/.bashrc` or `~/.zshrc` goes missing in a Code tab session on Linux or macOS, find out which Claude Code version that session is running and compare it with v2.1.304.

Another way to deliver the value is to add the variable to a saved local environment and start a new session from it. Variables such as `PATH`, `CLAUDE_CONFIG_DIR`, and `API_TIMEOUT_MS` are handled differently and have separate instructions.